**Is `Acme-Claude-Retention` fine as a bucket name, or should I use `-acme-claude-retention`?** *Picking a name for our EFS storage on S3.*

Neither name works. The first has uppercase letters, and the second starts with a hyphen. When you register an Amazon S3 bucket for customer-owned storage in Enterprise Frontier Safeguards (EFS, in beta), the `bucket_name` field in `provider_config` may contain only lowercase letters, digits and hyphens. It has to be 3 to 63 characters long, begin and end with a letter or digit, and contain no dots. It must also be globally unique. A name in the form `acme-claude-retention` meets the character and length rules.